**Our key service was unreachable and nobody got an email. Is that a bug?**

We've seen Anthropic's email after disabling a key, so I expected one for this outage on our Claude Platform workspace too.

**Answer:** It's the expected behavior. No one is told when the key management service holding your customer-managed key (CMEK) can't be reached. The email you remember belongs to a different event: revoking or disabling the key usually triggers one. In an outage, requests can keep succeeding for up to an hour and then fail, and the Messages API returns a 503 error with the code `cmek_key_unreachable`. To fix it, restore access to your key management service. A CMEK is your own key that Anthropic encrypts workspace data with, offered through Enterprise Frontier Safeguards (beta) or Enterprise Data Controls.